**`claude mcp add` servers and cloud scheduled tasks**

`claude mcp add` stores an MCP server on your machine, not on your claude.ai account, so the server does not appear in the connectors list of a Claude Code cloud scheduled task (formerly a routine, in research preview). There are two ways to use it in a task:

- Add it as a connector at claude.ai/customize/connectors.
- For a task with one repository, declare it in a committed `.mcp.json`.

The second option is unavailable when the task runs as threads in a project; add the server as a connector in that case.